Multi-file tasks on Claude.ai, such as a multi-channel content package, may take longer than usual. The reason is that Claude creates each deliverable individually. For a request covering a LinkedIn carousel, a Twitter thread, an email sequence, podcast talking points and an infographic outline, a user should expect a few minutes before the complete package is ready.